A `wait` call, in the async tools feature of the Claude Messages API, is meant to stay unanswered for a while. Claude makes it when a slow tool has been answered with `status: "running"` and there is nothing else to do or say. The application holds back its reply to `wait` until the slow tool finishes. Throughout that interval, no API request is open.